From an opening list of 8-15 companies to a final set of 5-10: that is how a peer group typically narrows once companies with unique circumstances are removed. Candidates qualify first by being in the target's industry or sector, and then by resembling it in business model and revenue streams, size (market cap and revenue), growth and margins, and end markets and geographies. These are the rules for selecting comparable companies in a trading comps analysis, a valuation based on similar listed companies, as given by the initiating-coverage skill's `valuation-methodologies.md` in Anthropic's anthropics/financial-services GitHub repository.